A platform engineer named Dmitri reads a script Claude wrote for a multi-stage audit. One stage names a specific model, the others name none, and his company restricts which models staff may use. He wants to know what each agent will actually run on.

In a Claude Code dynamic workflow, which orchestrates many subagents from a script, each agent's model is chosen in the same order Claude Code uses for subagents. A model that the script names for a stage takes the place of the per-invocation model in that order. If nothing else assigns a model, the agent uses the model of Dmitri's session. His company's restriction is an `availableModels` allowlist: when it blocks a model the script requests, that agent runs on a substituted model, under the same substitution rules that apply to subagents.